**Is a "customer-managed key" just another kind of Claude API key?**

*Total beginner. My manager asked me to read up on it, and I already have a key for calling the API, so I'm confused about why we'd need a second.*

They do different jobs. CMEK is short for customer-managed encryption keys, and the key in question encrypts stored data. You create it in your own cloud account's key service: AWS KMS, Google Cloud KMS, or Azure Key Vault. Anthropic then uses it to encrypt certain data at rest, while control of the key remains with you. Which key services you can choose from, and exactly which data gets encrypted, depend on the Claude product you use. The feature is optional.